**I use a screen reader with Claude Code. When I wipe out a word or a whole line, I think it can tell me what was removed. Is that so?**

Yes, provided you run in `--ax-screen-reader` mode. Claude Code 2.1.218 added screen-reader announcements of the deleted text for word deletions and line deletions in that mode. The shortcuts it covers are `Option+Delete`, `Ctrl+W`, `Cmd+Backspace`, `Ctrl+U` and `Ctrl+K`. Pressing one of them to delete a word or line leads to an announcement of the text that was removed.